**Fact-checking checklist: caveats to attach when citing Claude benchmark figures**

An editor reviewing a slide deck that borrows numbers from Anthropic's "Optimizing for cost and intelligence" guide can check each citation against the conditions below.

| If the slide cites | Confirm that it also says |
| --- | --- |
| Claude Sonnet 5.5 results from September 24, 2026 | The runs used a pre-release build of the model, and a fallback model answered none of the attempts. |
| A GDPval score | Grading was done by a Claude model, so absolute scores may not match published results. |
| The WideSearch cost-concentration chart | It shows 59 of 60 runs. |
| A SWE-bench Pro comparison | The benchmark is public, and Anthropic describes a check for recall on it. |

**GDPval.** OpenAI's 2025 benchmark grades knowledge-work deliverables against task rubrics. Anthropic's run on August 2, 2026, took 210 tasks of the released gold set and gave each a single attempt, so a slide should not describe the score as an average of repeated tries.

**Cost concentration.** This chart rests on its own 20-problem WideSearch run, 3 runs per problem, on August 3 to 4, 2026, with costs drawn from per-request billing records. The excluded sixtieth run had no cost stored with its result; it accounted for $10.91 USD of the $432.31 USD billed. A caption claiming that the chart covers the full total is inaccurate.

**SWE-bench Pro.** Scale AI's 2025 benchmark measures AI agents on long-horizon software engineering. Recall here means a model reproducing parts of a task it saw in training. Anthropic measured on a 482-problem subset chosen for compatibility with its evaluation harness, and those scores are not comparable to the public leaderboard.